**Whose usage limits apply when building slides with Claude**

The usage limits that apply when someone builds slides with Claude in PowerPoint are the ones attached to their existing Claude account. A person on the Team plan, for example, works through that same account and within its limits. Anthropic's changelog describes this arrangement for Claude for PowerPoint, the product that builds several slides at once for faster decks.